An identity token that the Claude API accepts just once is a problem for `terraform apply`, which makes a second connection during the same run. Single acceptance is the default on GitHub Actions, and in such a setting a pipeline built on the federation environment variables (`ANTHROPIC_FEDERATION_RULE_ID` and its companions) fails. Keeping the access token for that second connection solves it, and a Workload Identity Federation profile does exactly this. With the beta `anthropics/anthropic` provider, the pipeline names the profile in `ANTHROPIC_PROFILE`.